**A bug I'm chasing crosses our UI code and our server code, which live in separate GitHub repos. Must I merge them before a Claude Managed Agents agent can see both?**

There's no need to merge. A Claude Managed Agents session (beta) takes a `resources` array (`Resources` in C# and Go), and you add one `github_repository` entry per codebase. In this Python example, each entry carries its own `url`, `mount_path` and `authorization_token`:

```python
resources = [
    {
        "type": "github_repository",
        "url": "https://github.com/org/frontend",
        "mount_path": "/workspace/frontend",
        "authorization_token": "ghp_your_github_token",
    },
    {
        "type": "github_repository",
        "url": "https://github.com/org/backend",
        "mount_path": "/workspace/backend",
        "authorization_token": "ghp_your_github_token",
    },
]
```

The repositories are cloned into `/workspace/frontend` and `/workspace/backend` in the sandbox. List both when you create the session, because changing the mounted repositories later takes a new session.